The Claude Console, at https://platform.claude.com/, is where a developer signs up or signs in before making any first request to the Claude API. An account alone is half of the preparation; the other half is a credential, either a sign-in through the `ant` command-line tool or an API key. The request itself can then go out through cURL, through `ant`, or through a short program written with an Anthropic SDK.